`ResponseValidation` works per client or per call in the Anthropic C# SDK. With the value `true`, the SDK checks upfront that a Claude API response is well-typed. By default it doesn't, and `AnthropicInvalidDataException` is thrown only when a mismatched property is directly accessed. The second form below limits the check to one `Messages.Create` call, with `parameters` being a `MessageCreateParams`.

```csharp
// Whole client
AnthropicClient client = new() { ResponseValidation = true };

// Single method call
var message = await client
    .WithOptions(options => options with { ResponseValidation = true })
    .Messages.Create(parameters);
```